If a tool fired during a turn whose output missed its schema, look at the release date of your Claude SDK. The beta tool runner normally runs none of the tool calls from such a turn, but releases from before August 26, 2026, can run them, even when a call is unfinished. Moving to the newest SDK version addresses this case. The failed turns in question are those that end, on models later than Claude 5.5, with the stop reason `schema_enforcement_failed`.